OKX-Global-ATK-Simple, a plugin in the Claude marketplace, lets users monitor their own portfolio on the OKX crypto exchange via OAuth. The portfolio data it covers consists of balances, positions, earn holdings, transaction history and fees. Like the rest of the connector, this access is read-only.